Hoping to skip an onboarding step, a developer at a school timetable vendor tries to decode the string at the end of an agent token's issuer URL into a school district's name. Nothing readable comes out.

That ID is opaque. In a workload authorization grant, the short-lived JWT that identifies an agent in Claude Managed Agents (beta, available by request), Anthropic sets `iss` to the customer's issuer URL and `tenant` to the ID at its end:

```json
{
  "iss": "https://identity.anthropic.com/issuers/iss_abcdefghijklmnopqrstuv",
  "tenant": "iss_abcdefghijklmnopqrstuv"
}
```

The customer is the organization that runs the agents, and each has a unique issuer URL. The vendor gets that URL from the district through a channel where its identity can be confirmed, stores it in full with the account, and requires `iss` to match it exactly.